The message `Connected as <your-github-username>` in the Claude Code CLI, followed by claude.ai/code opening in the browser, means GitHub is now linked for cloud sessions. A different outcome is possible: no confirmation prompt appears, and a page for connecting GitHub opens. That happens in Claude Code v2.1.349 or later when the saved `gh` token is one that renews every few hours. Either result comes from running `/web-setup`.